Because authorising a connector is always started by its owner, Claude is instructed to tell plant staff that it did not attempt a connection when they ask whether it tried. It is likewise told not to take anyone's word, or an entry in `.mcp.json`, as proof that a connector works. The test is whether the connector's tools are present in the session and give a response. Both rules are set by `onboarding`, the setup skill of the Claude for Manufacturing plugin.